The server operator is the person to ask when you want to call a self-hosted Claude Managed Agents server that you don't run yourself. Request two things from them: the server's address and how to authenticate. Some operators use single sign-on, in which case developers follow the procedure for logging in from a terminal. On your own machine, install the `ant` CLI in its latest version before you begin.